**Q: First time submitting a plugin here! I heard the description has to be somewhere between 10 and 2000 characters to satisfy validate-plugins. Is that correct?**

Yes. The `validate-plugins` action in anthropics/claude-plugins-community, which validates Claude plugin marketplace repositories in CI, covers this in a rule called invariant I3. It requires a plugin's `description` to be 10–2000 characters long. I3 has a second condition that is easy to miss: the description must have no leading or trailing whitespace, so a stray space at the end breaks the rule even when the length is fine. I3 is in the default `warn-invariants` list (`"I1 I3 I5 I8"`), so by default a violation is treated as a warning instead of an error.